A workflow-defined agent, in Claude Managed Agents (beta) dynamic workflows, is an agent that the workflow creates for a run and that isn't taken from `workflows.predefined_agents`. Its system prompt comes from the workflow, while its model is the one the session agent uses. It also receives the session agent's `tools`, `mcp_servers` and skills. Today it receives all of them, but the API makes no promise about that. Each tool it receives keeps its permission policy.